A nephrologist consulting on a cancer trial is asked how the protocol should react when participants' kidney function declines. The template renal toxicity table in the clinical-trial-protocol skill, part of Anthropic's anthropics/healthcare repository, gives a draft to review. For creatinine elevation, Grade 2 (1.5-3× baseline) continues at the same dose level with weekly monitoring. Grade 3 (>3-6× baseline) is held until creatinine is ≤1.5× baseline or CrCl (creatinine clearance) is ≥50 mL/min, then restarts one level lower. Grade 4 (>6× baseline or dialysis) means permanent discontinuation. The table also has two rows for CrCl-based dosing: 30-50 mL/min reduces the dose one level, and below 30 mL/min means hold or discontinue. Protocols generated by the skill are preliminary and are not medical advice, so these thresholds need professional review.